**Creating a Zoom Video SDK client without a bundler**

A page that loads the Zoom Video SDK for Web from the CDN, with no bundler involved, cannot expect an export named `ZoomVideo`. That name has to be defined by the page itself, as the Zoom plugin for Claude shows:

```javascript
// CDN exports as WebVideoSDK, NOT ZoomVideo
// Must use .default property
const ZoomVideo = WebVideoSDK.default;
const client = ZoomVideo.createClient();
```

Two details matter in this code. Reading `.default` is required, and the global it is read from is called `WebVideoSDK`.